`"shell": "powershell"` marks a Claude Code hook as a PowerShell hook, one way to make hooks work in Claude Desktop on 3P on Windows without Git for Windows. Pair it with `"onFailure": "block"` and start the program with the call operator `&`:

```json
"shell": "powershell",
"onFailure": "block",
"command": "& \"C:\\path\\guard.exe\""
```

The program must be the last thing the command runs, and its stderr must not be redirected. In a `PreToolUse` hook, exit code 0 lets the tool call go on and 2 blocks it; a `.ps1` script does so through its own `exit 0` or `exit 2`.